# Review Notes on a Draft Claude Code Onboarding Wiki

A colleague drafted an internal wiki page that lists resources for deploying Claude Code at a company on a Claude Enterprise plan. These review comments compare the draft with the resources that Claude Academy lists.

**Draft:** "The rollout has three steps: setup, launch, and training."

*Comment:* The enterprise admin guide names four phases for a Claude Enterprise rollout. They are technical setup, launch, enablement, and scaling adoption. Please use those names and restore the final phase.

**Draft:** "Platform guides exist for Amazon Bedrock and Google Vertex AI."

*Comment:* Microsoft Foundry is missing. It has its own Claude Code guide, just as Amazon Bedrock and Google Vertex AI do. The Enterprise deployment overview sits in the same reference list and deserves a link as well.

**Draft:** "For governance, see the one guide on security and data."

*Comment:* These topics are not merged into a single guide. Claude Code's governance references for organizations include five: Security model, Server-managed settings, Zero data retention, Data usage, and Legal and compliance. List each by name so readers can find the right one.

**Draft:** "Announcement templates are available for email at launch."

*Comment:* This understates the communications toolkit in two ways. Its ready-to-send templates cover Slack and Teams in addition to email, and they span every stage of the rollout instead of launch alone.